While Claude works on a stylesheet, a front-end designer tweaks a color near the top of the same file in her own editor and saves. She expects Claude's next change to fail, but it goes through.

Claude Code's Edit tool allows an edit to a file that changed on disk since Claude's last read if two things hold. The `old_string`, the text being replaced, must match the file's current content exactly and unambiguously, and Claude Code must be able to read the file without prompting. Matching against the current content keeps this safe. The result mentions that the file has other changes, so Claude re-reads it before edits that rely on surrounding content.

Otherwise, such as when the `old_string` is stale or matches several times without `replace_all`, Claude reads the file again before editing.